A sales enablement specialist built a Claude plugin for proposal drafting. He has been adding coworkers one name at a time, and with requests coming from every department, the list is getting out of hand.

Publishing fits better. In the Claude apps, publishing a plugin puts it in the organization's library, where an Owner decides who can find and install it. **Share** has no option for the whole organization, so publishing is how a plugin reaches everyone.

Two conditions apply. Publishing is available on Team and Enterprise plans, and whether he can do it depends on the **Publishing** setting an Owner has chosen for the organization: **Requires review**, **Open**, or **Off**. If the setting allows it, he opens the plugin from his plugins list and selects **Publish to org** at the top of its page.